**Q: I copied a request template from an old tutorial, and it has some randomness settings in it. Total beginner, so should I keep them for Claude Fable 5.2?**

Delete them. The settings you mean are the sampling parameters, named `temperature`, `top_p` and `top_k`, and a request to Claude Fable 5.2 (`claude-fable-5-2`) should omit all three. The reason is practical: certain values of these parameters cause the request to be rejected with a 400 error. Leaving the three fields out of the request avoids that failure, so you don't have to guess which numbers are safe. If you want to know exactly which values trigger the error, Anthropic's "Sampling parameters" guidance lists them.